Biomni, the Claude-powered biomedical agent, is credited in Anthropic's customer case study with a 100x speedup in bioinformatics analysis. The case study says researchers can test in hours hypotheses that would have taken months of setup. It also claims that a single scientist can pursue multiple research threads that previously required entire teams, and that resource-limited labs gain access to cutting-edge analytical capabilities.